When a connection drops or stalls partway through a stream, the Claude Python SDK's broad `APIError` class doesn't catch it. That case needs `httpx2.TransportError`, from the HTTP library the SDK uses, `httpx2`. Failures that happen earlier map to classes in the `anthropic` package. If the SDK gave up waiting, catch `APITimeoutError`. Any connection failure ahead of a response, that timeout included, is an `APIConnectionError`. Error responses, stream error events, and these early failures all fall under `APIError`.